**Q: With the Zoom Meeting SDK on Linux, I call `Join` on the line right after `SDKAuth`, right?**

Not in the pattern that the Zoom plugin's `meeting-sdk/linux` skill shows. Its quick start joins from inside the `onAuthenticationReturn(AuthResult ret)` callback, and only when `ret` equals `AUTHRET_SUCCESS`:

```cpp
void onAuthenticationReturn(AuthResult ret) {
    if (ret == AUTHRET_SUCCESS) {
        JoinParam join_param;
        join_param.userType = SDK_UT_WITHOUT_LOGIN;

        auto& params = join_param.param.withoutloginuserJoin;
        params.meetingNumber = 1234567890;
        params.userName = "Bot";
        params.psw = "password";
        params.isVideoOff = true;
        params.isAudioOff = false;

        meeting_service->Join(join_param);
    }
}
```

The bot sets `userType` to `SDK_UT_WITHOUT_LOGIN` and fills the matching `withoutloginuserJoin` fields: the meeting number, the user name, the password, and whether video and audio are off. The example joins with video off and audio on, then calls `meeting_service->Join(join_param)`.